An agent update in Claude Managed Agents (beta) changes the reusable configuration of an agent, and it generates a new version whenever the configuration actually changes. Fields left out of the request keep their stored values, so the request needs only what is being changed. In the Python SDK the method is `client.beta.agents.update`. The API rejects updates aimed at archived agents.

```python
client.beta.agents.update(
    agent.id,
    description="Writes and reviews code.",
)
```